**What are my options for changing a setting in Claude Code?**

There are three routes, and the right one depends on what you want to change and for how long. Settings are the JSON keys that control how Claude Code behaves, such as its starting model or what it may run without asking.

First, the `/config` menu in the terminal interface handles a short set of personal options and saves your choice for you. Second, you can open a settings file such as `~/.claude/settings.json` in an editor and add or change a key directly. Third, you can set a value from the command line when you start `claude`, which affects that one session and saves nothing.